**Runbook: working the approval queue**

*For operators of a service that drives Claude Managed Agents (beta) on Amazon Bedrock with AgentCore Runtime as the sandbox.*

**Background.** A tool call may need approval before it runs. The session then pauses and our client has a confirmation request to answer. Webhook notifications are not available on Amazon Bedrock, so none will announce the pause.

**When a request appears in the queue**

1. Review the call and decide.
2. Respond to the confirmation request. If three calls are pending, make three requests, because each confirmation is sent in a request of its own.
3. If the work should not continue, interrupt the session instead.

**When a request has been sitting for a long time**

Do not expect it to expire. The session has no time limit on waiting, and only a response or an interruption from the client ends the pause. The container has no such guarantee: on AgentCore Runtime, a long wait can outlast both the session's container and the files in it. Check whether the session's working files still exist before you rely on them.

**When the dashboard shows a blank permission column for custom tools**

The column reads the `evaluated_permission` field of `agent.custom_tool_use` events. Those events have no such field unless at least one of the agent's custom tools has a `permission_policy`. Ask the agent's owner to set a policy on one or more custom tools. In the Java and PHP SDKs the two names are `evaluatedPermission` and `permissionPolicy`, and in C# and Go they are `EvaluatedPermission` and `PermissionPolicy`.